**With the Firecrawl plugin for Claude Code, I assume I always have to hand it the URLs I want scraped. Is that right?**

Not always. The Firecrawl plugin includes an AI agent for autonomous multi-source data gathering, and that agent requires no URLs. You start it with this command:

```
/firecrawl:agent
```

Then you describe, in plain language, the data you need. The agent finds that data, navigates to it and extracts it across multiple websites on its own. This suits cases where you know what information you want but not which sites hold it. When you already have a specific page in mind, `/firecrawl:scrape` extracts that single webpage as clean markdown.